# Shift handover: Claude Enterprise MCP tunnel upgrade, paused before deployment

**Where things stand.** The upgrade of our Kubernetes tunnel stack through Argo CD is on hold. Nothing new has been deployed.

**What I did.** I ran the cosign check (cosign 3 or later) over the release's three signed artifacts, all under `us-docker.pkg.dev/anthropic-public-registry`: `charts/tunnel`, `images/tunnel-gateway` (the proxy), and `images/tunnel-client`. The check prints one `Verified` line for each artifact whose signature and provenance pass. I got two. A release with fewer than three is not to be deployed, so I stopped. Argo CD wouldn't have caught this, since it, Helm, and Docker all skip these signatures, which is why the check runs before each install or upgrade.

**What to do next.**

1. Copy the chart version and all three `sha256:` digests again from the MCP tunnel releases page. Don't read them from the registry: older signed releases verify too, so a pass there wouldn't show that you have the right one.
2. While on that page, see whether it gives a new `--certificate-identity-regexp` value, which it does when the signing identity changes.
3. Rerun the check. If the count is still short, look for the fix in the "Verification fails" troubleshooting entry.
4. With three lines, copy the release to our private registry. Without a private registry, deployment would go straight by those digests.

**One more dependency.** Our network has a forward proxy. Its setup has to precede an install, and it was completed for this one, so it needn't be repeated. The images we built for it came from the previous release, though, and they have to be rebuilt on the release being verified.